A gardening planner asks Claude what to sow this weekend, and a single Claude API response comes back with three `tool_use` blocks (requests to run the app's tools): frost dates, seed stock and a soil-model simulation. The developer's loop runs the first, replies, and drops the other two.

Claude can request multiple tools in one response, and the loop must handle all of them before continuing. Run each call, collect one `tool_result` per call, and send them back together in a single `user` message. A call that failed still gets a result, marked `"is_error": true`.

The simulation may be slow. With async tools, that call is represented in the same `user` message by a running result, and its actual outcome follows in a later message. The frost dates and seed stock go back alongside the running result.